**Our `spawn-runner` hook gets killed at the timeout and takes the runner down with it. I'll just raise `--hook-timeout` to something big, right?**

Raising it only delays the stop. In Claude Code self-hosted environments (public beta on Team and Enterprise plans), the orchestrator stops a `spawn-runner` hook, the executable that starts on-demand runners, once `--hook-timeout` ends, and it stops every process under the hook as well. A hook that waits for its runner on the orchestrator's host is still running at whatever deadline you set, so a longer timeout means the runner stops later, and a turn still in progress is cut off then. The real fix is to change what the hook does: submit the runner to your platform, then exit 0 without waiting for it.